Dan freelances for several clients and starts many Claude Code conversations a week. When he wanted to return to last Tuesday's work, the list of past conversations first showed only a handful, and the one he needed was rarely among them. He also runs teams of agents and was used to moving up and down between them with two shortcuts.

Claude Code 2.1.47 (February 18, 2026) changed both. The resume picker, the list for choosing a session to continue, had its initial session count raised from 10 to 50 for faster session discovery. Teammate navigation was simplified to use only Shift+Down instead of both Shift+Up and Shift+Down. The movement wraps, so from that version Dan kept pressing Shift+Down to come around to an earlier teammate instead of reaching for Shift+Up.